Symbolic links must not be followed when a session's files are copied from `/workspace` on self-hosted Claude Managed Agents. Before pulling files from the session's running container or pod, or from its volume mounted read-only, pick a copy tool that doesn't follow them. One tool that meets this condition is `tar`.